**Q: I've never timed our setups; I only have rough guesses. My understanding is Claude for Manufacturing will still use them for quoting. True?**

True, and they get labelled. The plugin's onboarding interview collects machining data that feeds the hours ladder in the `quote-build` skill when a part has no current routing. For each machine class, such as saws, 3-axis mills or lathes, it records the work centers, the cell, setup hours and tool-change minutes. Claude is instructed to ask whether each figure was measured or is a best guess, and to record `measured` or `assumed`. An assumed figure is still used, but it is named whenever it drives a variance.